**My Admin API write to the Claude Desktop configuration succeeded, so the connection settings must be valid. Why can't users' apps connect?**

A successful write doesn't guarantee a usable connection. Writes to `/v1/organizations/desktop_config` pass through the same server checks as a save in the Enterprise Admin Console, but the console runs additional checks before it saves, and an API write doesn't get those. The API can therefore store a connection that users' apps can't use. Go through the `config` object in your document and make sure it contains every setting your provider requires, including how users authenticate. Then send the corrected document as a full write with `config`, `status`, and `group_settings`.